**Building a research bot: Claude searches the web, then returns JSON in my schema. Where in the response is the final JSON?**

It's in the last `text` block. When a Claude API request combines server tools, such as web search, with JSON outputs (`output_config.format`), the response can contain several `text` blocks. An earlier one can hold text, or even JSON, that Claude wrote around a tool call, so a block that parses cleanly isn't necessarily the answer.

This affects which SDK method you call. The parse helpers in the Python and TypeScript SDKs read the first `text` block. Send these requests with `client.messages.create()` instead, and pick out the last `text` block yourself. With web search, the request succeeds but the JSON carries no citations.